**Q: I'm new to the Claude API and want to keep costs low from the start. Should I begin tuning right away? And do I have to use Opus because Anthropic's cost notebook does?**

Hold off on tuning until three things are done: get your use case working on a capable model, build an eval that tests output quality, and measure a baseline. That is step one of the checklist in the Claude Cookbook guide "Cost Optimization on the Claude API."

Opus isn't required. The notebook sets Opus as its default workhorse:

```python
OPUS = "claude-opus-5"
MODEL = OPUS
```

Your use case might warrant a different intelligence ceiling than `claude-opus-5`. The baseline eval helps you identify the right model to start from.